To reach a Foundry resource through a proxy or some other address, a self-hosted Claude Managed Agents server on the `foundry` provider takes a URL that ends in `/anthropic`. That URL replaces the default destination, `https://<resource>.services.ai.azure.com/anthropic`, where `<resource>` stands for the resource's name. The name and the URL are alternatives, so configure only one. The name belongs in `inference.foundry.resource` (`CMA_INFERENCE__FOUNDRY__RESOURCE`), and the custom URL belongs in `inference.foundry.base_url` (`CMA_INFERENCE__FOUNDRY__BASE_URL`).